**Q: OpenTelemetry export in Claude Desktop on third-party (3P): who receives it, and is it anonymous?**

Your organization receives it. The OpenTelemetry export goes to your own collector and not to Anthropic.

It isn't anonymous: the export identifies the user directly. That makes it different from the random device identifier in the `ant-did` file, which holds no name or email address and which the app sends to Anthropic while essential or non-essential telemetry is on.

The key to look at for this topic is `endUserAttribution`, which relates to user attribution, meaning how the export identifies the user. Expect whoever works with your collector's data to be able to see which user the records belong to.